**I left `advisor` out of my update, but the agent still has one**

*My Claude Managed Agents agent uses `multiagent_20261001`. I updated it without the `advisor` key, expecting that to remove it. Consultations keep happening. Why?*

Omission doesn't remove it: an update that leaves `advisor` out keeps the existing advisor, the model your primary thread consults mid-turn. In Managed Agents (beta), you disable it explicitly. For an agent that already has the `multiagent_20261001` type, update the agent with this as the value of `multiagent`:

```json
{"type": "multiagent_20261001", "advisor": {"type": "disabled"}}
```

Check the agent's current type first. This block is meant only for agents already on `multiagent_20261001`. Sent to an agent on the older `coordinator` type, it changes the type, which replaces the whole block and drops the `agents` list.